A solar-panel installer's back office runs a Java setup job that creates a cloud workspace for an AI quoting agent. The job finishes without output. To keep track of what it made, the developer has been writing the workspace's name into a spreadsheet, and she would rather log its actual identifier.

In Claude Managed Agents, the object returned by the Java SDK's beta create call carries that identifier. Calling `environment.id()` returns it, in the form `env_...`:

```java
var environment = client.beta().environments().create(EnvironmentCreateParams.builder()
    .name("quote-env")
    .config(BetaCloudConfigParams.builder()
        .networking(BetaLimitedNetworkParams.builder()
            .allowPackageManagers(true)
            .allowMcpServers(true)
            .build())
        .build())
    .build());
System.out.println("Environment ID: " + environment.id()); // env_...
```

The name, `quote-env`, is a value she chose and passed to `.name(...)`. The ID is read from the returned object after creation, and its `env_` prefix is easy to recognize in the job's log.